**Q: I figured more tools is always better, so every agent in my Managed Agents team has web search. Any reason to take it away from the writer?**

Yes. In a Claude Managed Agents (beta) team where a researcher vets the findings and the coordinator passes them on, a downstream writer should work only from what it is handed. Disabling its web tools keeps the output grounded in those vetted findings instead of whatever a fresh search returns. In the Anthropic Python SDK, turn both tools off in the `tools` argument of `client.beta.agents.create`:

```python
tools=[
    {
        "type": "agent_toolset_20260401",
        "configs": [
            {"name": "web_search", "enabled": False},
            {"name": "web_fetch", "enabled": False},
        ],
    }
]
```

The researcher keeps `web_search` and `web_fetch`, since tools are configured on each agent.